**Does passing `workspace_id` when updating a federation rule add that workspace to the ones it already has?**

It replaces rather than adds. In the Claude API's beta Update Federation Rule endpoint (`POST /v1/organizations/federation_rules/{federation_rule_id}`), the `workspace_id` body parameter replaces the rule's existing single workspace enablement, and the previous one is removed. The parameter suits a rule that is enabled for one workspace and should move to another. If the rule is enabled for more than one workspace, the request is rejected with a 400 error. In that case, use the `/federation_rules/{federation_rule_id}/workspaces` sub-resource instead. The workspace you name must exist in your organization.